Mei is writing the error handler for a publishing tool that stores manuscripts through the Claude API. She wants a separate branch for each file-specific failure and wonders whether checking the HTTP status is enough to tell them apart.

The status alone will not do it. The Claude Files API documents three error codes, and two of them share a status:

```
file_not_downloadable    HTTP 400
storage_quota_exceeded   HTTP 400
file_expired             HTTP 404
```

A 400 can mean that the file has `downloadable: false`, or that the organization's file storage quota is exhausted. A 404 with `file_expired` means the file's `expires_at` has passed. Since the two 400 cases have different causes, Mei branches on the `error_code` value and writes three handlers, one for each string.